The owner of a small online cooking school wakes up to find a lesson video removed, with a message from the host that someone has claimed copyright. She does not know where to start. Respond mode of the takedown skill, in the ip-legal plugin of Anthropic's claude-for-legal repository, triages a DMCA §512(c)(3) takedown notice that the user received:

```
/ip-legal:takedown --respond
```

The skill has Claude work in four steps. First it reads the notice and extracts its details. Second it assesses the notice. Third it presents four options with tradeoffs (comply, send a counter-notice, engage the sender, or ignore) and recommends one with two sentences of rationale. Fourth it writes a triage memo. The result is a first read of the notice and not advice; an attorney evaluates before she counter-notices or decides not to respond.